**Choosing a log destination for an MCP server**

A developer whose Model Context Protocol (MCP) server runs over a stdio transport can write its logs to `stderr`, and one who wants structured observability can turn to OpenTelemetry. These are the two recommended migration targets for implementations that already use the protocol's built-in log messages. That built-in mechanism, MCP Logging, was deprecated in protocol version `2026-07-28`, so existing users SHOULD move to one of these alternatives and projects starting fresh SHOULD NOT pick it up.